Halfway through building a themed crossword with a user, a puzzle-construction app is rolled back from Claude Opus 5.6 to Claude Opus 5.5. The developer wonders whether the model's earlier reasoning about the grid survives, and whether stored messages must be trimmed first.

The reasoning doesn't carry over. Claude Opus 5.6's thinking blocks, the parts of a response that hold its reasoning, can't be used by any other model. That holds for a rollback and equally for a refusal fallback, where a declined request is retried on another model.

No trimming is needed, and the app should keep sending the full history. The API drops any thinking block that the receiving model can't read and doesn't bill for it. Keeping the blocks also pays off later: if the conversation switches back to Claude Opus 5.6, that model reads its own blocks again.